**`run` and `exercise` compared**

Anthropic's Computer Toolset Quickstart (anthropics/claude-quickstarts) ships two scripts that use the same example driver, the code that performs desktop actions on a VNC server. One has a model in the loop and the other does not.

| | `run` | `exercise` |
| --- | --- | --- |
| Python command | `python run.py "<task>"` | `python exercise.py` |
| TypeScript command | `npm run start -- "<task>"` | `npm run exercise` |
| Origin of the tool calls | The model | The script, which sends the calls a model would send |
| API key | Needed | Not needed |
| Output | The model's messages as they arrive | Each `tool_result` as the model would see it, screenshot bytes elided |
| Approval | Asks for `y` before anything but a screenshot | Approves every call |

The approval difference comes from the toolset's `confirm` option. In `run`, that option displays a call and lets it proceed only on a `y`. In `exercise`, the `confirm` that is passed accepts everything.

`run` is the recommended starting point. After building the driver it hands it to the SDK's tool runner, then prints tool calls followed by the final answer. It treats the entire command line as the task, so `--help` reaches the model under `run.ts`, which reads no options, while `run.py` responds to it directly. Only the SDK's abstract toolset is used, which means a replacement driver can be built, passed in `tools`, looped over with the tool runner and closed at the end in the same manner.

`exercise` goes through the entry point that the tool runner uses. It expects six calls to be answered and two to be refused with `is_error`, and any other outcome makes it exit non-zero.